# Support thread: "Our stored chat can't be resumed"

**Customer:** One saved conversation in our Claude API app gets a 400 about a `thinking` block on each attempt. Is it lost?

**Engineer:** No. Preserved thinking checks that history before a replayed block is unchanged, and constant failure means the edit was saved into that session. Send `prefix_mismatch_behavior: "drop_block"` for the whole session, or strip the invalid thinking. Thinking generated afterward holds as long as nothing earlier changes again.

**Customer:** Our client can't send that setting.

**Engineer:** Then strip by hand, which is also the route when thinking is off, or after removing a secret, personal data or injected text, because `"drop_block"` leaves that thinking in stored history. Delete the block named in the error and each `thinking` and `redacted_thinking` block after it, and never put them back. If the history has `role: "system"` messages or two same-role messages in a row, delete all such blocks.

**Customer:** That worked. Are we finished?

**Engineer:** Not until you find the edit, or new sessions will break the same way.

**Customer:** I exported the messages from our ORM and they look identical between turns.

**Engineer:** An export rebuilt from ORM or domain objects hides re-serialization, which is what the check catches. Capture the requests at the HTTP layer.

**Customer:** Could our contractor replay that capture with their company's key?

**Engineer:** The blocks would be dropped with no diagnosis, revealing nothing about your harness. Replay with a key from your organization, since it produced the capture.